Who can raise a spend limit on usage credits in Claude Code depends on the plan. A Team or Enterprise user who manages billing changes it under **Organization settings > Usage**, and other users ask an admin. A Pro, Max, or Ultra subscriber raises the monthly spend limit on claude.ai under **Settings > Usage**. One Claude Code command serves both groups, acting as the alternative for Pro, Max, and Ultra and forwarding the request to the admin on Team and Enterprise: `/usage-credits`.